**My document built with the `docx` library has two numbered lists, and the second one starts at 4 instead of 1. What did I do wrong?**

Most likely both lists use the same numbering `reference`, the name of an entry in the Document's `numbering` config. Each reference creates an independent numbered list. Reusing one continues the count (1, 2, 3, then 4, 5, 6), while a different reference restarts at 1. For that reason the docx skill tutorial (docx-js.md) in the resume-generator demo of anthropics/claude-agent-sdk-demos says to use a unique reference name for each separate numbered section. Define a second config entry and point the later list at it:

```javascript
new Paragraph({ numbering: { reference: "second-numbered-list", level: 0 },
  children: [new TextRun("Starts at 1 again (because different reference)")] })
```